**What does "value before credentials" mean?**

*Someone on my team used the phrase about Claude Managed Agents. In my experience, step one of any platform setup is pasting in secrets.*

It names the philosophy behind onboarding for Claude Managed Agents, and it reverses the order you're used to. You go from an idea to a runnable session (a session being one run of the agent) before any request for authentication. Both guided routes follow it: the Console quickstart and the `/claude-api managed-agents-onboard` command.

Credentials aren't skipped. If your design needs one, it is flagged while the agent is being configured, then collected once at session setup. You reach that step with the agent and its environment, the sandbox, already defined.